**Three resources that outlast a dream run**

Running a dream in Claude Managed Agents (research preview) involves an asynchronous pipeline that rebuilds a memory store from an existing store and past session transcripts. When the run ends, three distinct resources remain, each with its own rules.

The first is the **dream record**. Once it is `completed`, `failed` or `canceled`, you may archive it, which in the Python SDK is `client.beta.dreams.archive(dream.id)`. The call fills in `archived_at` and leaves `status` as it was. It cannot be reversed, because no unarchive operation exists, and repeating it is an idempotent no-op. On a `pending` or `running` dream it returns 400, so such a dream must be canceled first. An archived dream drops out of default list responses, yet it can still be read by ID.

The second is the **pipeline session**. From the time the dream is `running`, the `session_id` field names the session doing the work, and streaming its events gives a real-time view of the dream's reads and writes. This session is archived when the dream reaches a terminal state. It is not deleted, and the transcript stays available.

The third is the **output memory store**, an ordinary store in your workspace that is separate from the input. After `completed` it is fully populated. After `failed` or `canceled` it persists with partial contents, which you can inspect to see what was produced before the stop. Archiving the dream has no effect on this store. If you do not want it, clean it up separately through the Memory Stores API.